**Docusign and Claude**

Docusign said that, working with Anthropic, it is bringing the Docusign platform directly into Claude. The stated purpose is to let legal and cross-functional stakeholders create, review and move agreements forward using natural language. In its statement on Anthropic's Claude for legal teams page, Docusign observed that legal sits at the center of every agreement but that the work is too often disconnected from the rest of the business.